**Q: Our quality team isn't very sure the vendor is the cause, and it wasn't even the top-ranked explanation. What would the claude-for-manufacturing plugin do with a supplier-caused flag like that?**

Those two conditions show up in the flag as `confidence`, an enum of `high`, `medium` or `low`, and `is_leading_candidate`, a boolean for whether this was the top-ranked causal chain. If `confidence` is `low`, or `is_leading_candidate` is false, `supplier-quote-request` degrades rather than blocking. It proceeds as an exploratory alternate-source search and labels it as such, not as a response to an established supplier failure. Either condition is enough. The flag still needs `approval_state` set to `approved` before any sourcing action starts.